**Timeline: reporting an unanticipated adverse device effect**

The protocol template in Anthropic's clinical-trial-protocol skill (anthropics/healthcare repository) includes example text for device trials in section 8.3.6, Serious Adverse Event Reporting. The text is a guide to be customized, and it follows this sequence.

**Starting point: an effect occurs.** Citing 21 CFR 812.3(s), section 8.4.1 of the template describes an unanticipated adverse device effect as any serious adverse effect on health or safety, or any life-threatening problem or death, caused by or associated with a device, if it was not previously identified in nature, severity or degree of incidence in the investigational plan or application. A supplementary plan or application counts too. The term also covers any other unanticipated serious problem associated with a device that relates to the rights, safety or welfare of subjects. For device protocols, such an effect could fall within the definition of an unanticipated problem.

**The investigator's clock: it starts on first learning of the effect.** The study investigator completes an Unanticipated Adverse Device Effect Form and submits it to the study sponsor and to the reviewing Institutional Review Board (IRB). Submission is due as soon as possible, and in no event later than 10 working days after the investigator first learns of the effect.

**The sponsor's clock: it starts on first notice.** The study sponsor is responsible for evaluating the effect. Within 10 working days after first receiving notice, the sponsor reports the results of that evaluation to the Food and Drug Administration (FDA), to all reviewing IRBs and to participating investigators.

**Afterwards.** The sponsor submits such additional reports concerning the effect as the FDA requests.